Workspaces confine what a Claude API request can reach. A workspace is a division of a Claude Platform organization, identified by an ID with the `wrkspc_` prefix, and an ordinary request runs in exactly one of them. Resources inside that workspace are available to the request, and resources in any other workspace aren't. Organization-level requests, with Admin API calls as an example, are the exception because they don't run in a single workspace.